**Allow direct messages (Claude Tag)**

**Allow direct messages** is the Claude Tag toggle to turn off when closing one-to-one Slack DMs from members who have connected a Claude account. It's needed because the per-scope switches, which turn Claude on or off for a workspace or channel, don't cover those DMs. Members who haven't connected a Claude account are a different case, and a separate control stops their direct messages.